**Must I declare basic tooling under `packages` before my agent can run anything?**

*Coming from bare container images, I'm used to installing every interpreter and utility by hand. Same deal in Claude Managed Agents?*

No. Cloud sandboxes in Claude Managed Agents (beta), the ones created from a `type: cloud` environment, come with common language runtimes, databases and command-line tools preinstalled. The Cloud sandbox reference gives the full list, so check it before adding anything.

The environment's `packages` field installs further packages into the sandbox before the agent uses it, through apt, cargo, gem, go, npm or pip, and versions can be pinned. If the environment specifies `packages` and uses `limited` networking, set `allow_package_managers` to `true`; otherwise the API rejects the request with a 400 error.